`client.beta.messages.stream` in the Python SDK streams Claude Messages API responses with threshold compaction, the beta that summarizes older context automatically. A `content_block_start` event with block type `compaction` marks the summary block, and a `compaction_delta` delivers the summary in `delta.content`. After the loop, `stream.get_final_message()` supplies the content to append.

```python
client = anthropic.Anthropic()
messages = [{"role": "user", "content": "Help me build a website"}]

with client.beta.messages.stream(
    betas=["compact-2026-01-12"],
    model="claude-opus-5-6",
    max_tokens=16000,
    messages=messages,
    context_management={"edits": [{"type": "compact_20260112"}]},
) as stream:
    for event in stream:
        if event.type == "content_block_start":
            if event.content_block.type == "compaction":
                print("Compaction started...")
        elif event.type == "content_block_delta":
            delta = event.delta
            if delta.type == "compaction_delta":
                print(f"Compaction complete: {len(delta.content or '')} chars")
            elif delta.type == "text_delta":
                print(delta.text, end="", flush=True)

    message = stream.get_final_message()
    messages.append({"role": "assistant", "content": message.content})
```